A backend engineer at a publishing house, Tomasz, is used to sending JSON bodies to web APIs. To upload his style-guide instructions to Claude, he began writing code that reads each file into a string and packs everything into one JSON object.

That shape is wrong for the Claude API's Create Skill endpoint (`POST /v1/skills`, in beta). Its body is form-data, sent with `Content-Type: multipart/form-data`, and the Skill's files travel as uploads in a parameter named `files[]`, which is an array of files. Tomasz can drop the JSON packing and attach the files directly:

```bash
curl https://api.anthropic.com/v1/skills \
    -H 'Content-Type: multipart/form-data' \
    -H 'anthropic-version: 2026-10-21' \
    -H "Authorization: Bearer $ANTHROPIC_API_KEY" \
    -F 'files[]=@/path/to/file'
```

The brackets are part of the parameter name. The uploaded files must share one top-level directory with a `SKILL.md` file at its root.